A deployment script for a food delivery dispatcher timed out while updating the networks allowed to call Claude. The developer cannot tell whether the update landed and is tempted to fire it again at once.

Claude Platform's IP allowlist Admin API (beta header `admin-ip-allowlist-2026-10-22`) treats two cases differently. A request that was refused stores nothing. A timeout, a 503 or an automatic retry leaves the outcome open, because an earlier attempt may have been saved. A 503 means the list couldn't be read or saved, or that the save couldn't be confirmed.

The developer should pause a few seconds and read the list before retrying. In the Python SDK:

```python
client = anthropic.Anthropic()

allowlist = client.beta.organization.ip_allowlist.retrieve()
print(allowlist.ip_ranges, allowlist.ip_ranges_version)
```

Resending a write that was in fact saved has no effect, provided nothing else altered the list meanwhile.